**Q: I figured a government edition would always make Claude check with the user before running a shell command. Is that the out-of-the-box behavior?**

It isn't. Claude for Government ships with **Require approval for each command** off, and while it is off, commands can run without asking. When an administrator turns it on, Claude Desktop asks the member before Claude uses its shell tool. The setting applies to Claude Desktop and Claude Code, and you'll find it in the **Integrations** category of the admin portal's **Config** page. It is distinct from **Shell commands**, which is on by default and decides whether Claude can run shell commands at all.